**Worked example: finding the PIN in a Zoom Cobrowse integration**

A developer is adding the Zoom Cobrowse SDK to a web application and wants to know where the session PIN appears. The PIN is the value an agent uses to join a cobrowse session. The Cobrowse SDK API reference in the partner-built Zoom plugin (in Anthropic's knowledge-work-plugins repository) mentions PINs in three places: the config, a method's return value and an event.

The developer first creates the SDK instance from a config object:

```javascript
const cobrowse = new ZoomCobrowse(config);
```

If the application is to use custom PINs, two config options apply. `byop.enabled`, a boolean, turns custom PINs on. `byop.pin`, a string, is where the custom PIN value goes.

Next, the developer subscribes to `sessionStarted` and starts a session:

```javascript
cobrowse.on('sessionStarted', (session) => {
  // session.pin - PIN for agent to join
  // session.sessionId - Unique session ID
});

const session = await cobrowse.startSession();
// Returns: { pin: string, sessionId: string }
```

There are now two places to read a PIN. The awaited `startSession()` call produces an object with two string fields, `pin` and `sessionId`. The callback for `sessionStarted` gets a session object with the same two field names.

The two fields have separate roles. `session.pin` is what the agent needs in order to join, and `session.sessionId` uniquely identifies the session. Since both the config option `byop.pin` and the returned `pin` are typed as strings, the developer handles a PIN as text in either place.